# Choosing how to share a Claude Code skill

A Claude Code skill that only one developer uses helps that one developer. Shared across a team, a PR review skill standardizes how code gets reviewed. There are three main routes for sharing: a Git repository commit, a plugin distributed through a marketplace, and enterprise managed settings. The choice depends on who needs the skill and whether using it is optional.

**Is the skill tied to one codebase or one team?** Commit it to the repository under `.claude/skills`. This is the simplest route. Everyone who clones the repository receives the skill with nothing extra to install, and changes you push arrive with each teammate's next pull. Team coding standards, project-specific workflows and skills that refer to the structure of the codebase belong here.

**Would the skill help people outside your immediate team?** Package it in a plugin. Plugins add custom functionality to Claude Code and are designed for sharing across teams and projects. They are the best fit when a skill is not too project-specific and community members elsewhere could use it.

**Must everyone in the organization follow it?** Have an administrator deploy it through managed settings. Enterprise skills have the highest priority, so a personal or project skill with the same name is overridden. That behavior suits mandatory standards, security requirements, compliance workflows and coding practices that have to be consistent everywhere.

| Situation | Route |
|---|---|
| The skill describes this repository's layout | Repository commit |
| The skill is general and useful across projects | Plugin through a marketplace |
| The skill is mandatory organization-wide | Managed settings |